**A slower reply after a long meeting**

Kwame, an engineering manager who still codes, leaves a conversation with Claude open in VS Code while he sits in meetings. The first reply after he returns sometimes takes longer than the ones before the break, and he watches his costs.

A possible cause is an expired prompt cache. After the prompt cache expires, the next response can be slower and more expensive. The Claude Code VS Code extension tracks this with a clock icon in the prompt box, at the bottom of the chat panel, which follows when the cache expires.

Kwame can check the clock icon before stepping away and send a pending follow-up before expiry. The icon is separate from the context indicator, the other indicator in the prompt box, which shows how much of the context window is used.